**Cross-session messaging in Claude Code**

Cross-session messaging is the Claude Code feature that lets Claude message your other sessions. With it, Claude passes a message from one of your sessions to another. It belongs to the extension layer, the group of features added on top of Claude Code's built-in tools, alongside CLAUDE.md, Skills, subagents, MCP, hooks and plugins. A dedicated guide gives its setup instructions, examples, and configuration options.